**Is `anthropic-version` required on the Claude API's Delete Spend Limit call?**

*New to Anthropic's organization endpoints. Must I send a version header when deleting a spend limit, and what value would I use?*

It isn't required. The beta Delete Spend Limit endpoint, `DELETE /v1/organizations/spend_limits/{spend_limit_id}`, accepts `anthropic-version` as an optional header whose value is a string. Anthropic's example request for this endpoint does include it, with the value `2026-10-21`:

```bash
curl https://api.anthropic.com/v1/organizations/spend_limits/$SPEND_LIMIT_ID \
    -X DELETE \
    -H 'anthropic-version: 2026-10-21' \
    -H "Authorization: Bearer $ANTHROPIC_API_KEY"
```

Here `$SPEND_LIMIT_ID` holds the ID of the limit being deleted, and `$ANTHROPIC_API_KEY` holds your API key.